**How to build M&A Activity in the S&P Global IB/M&A tear sheet**

These steps follow the Investment Banking / M&A reference of the tear-sheet skill in S&P Global's plugin (GitHub repository anthropics/financial-services). M&A Activity has two tables: the company's own deals, and comparable deals in its sector.

1. **Lay out the company's own transactions.** Use five columns: Date, Target / Divested, Deal Value ($M), Type (Acquisition / Divestiture) and Rationale. Give Deal Value its own column and never fold the figures into Notes or Rationale, since bankers scan for numbers. With no deals found, write "No disclosed transactions in the last 5 years."

2. **Print every value that the tools return.** This is a hard rule. Replacing a known deal value with "Undisclosed" is a data integrity violation, and the word belongs only on a transaction for which the M&A tools genuinely return no value.

3. **Search narrowly for comparable deals.** Use the company's specific industry, for example "cloud infrastructure software M&A" in place of "technology M&A". If the user specified comparable companies, also look for transactions involving them.

4. **Fill in Comparable Sector Transactions, data permitting.** Its columns are Date, Target, Acquirer, EV ($M), EV/Rev and EV/EBITDA, where EV is enterprise value. When the tools lack the data, write "Comparable transaction data not available from data source." Do not fabricate precedent multiples, meaning the multiples of those earlier deals.

5. **Style the headers.** M&A Activity is the tear sheet's signature part, so its table headers take the Accent color #2E75B6 as fill, with white bold text. Every other table keeps the standard #D6E4F0 header, and the contrast is meant to catch the eye on a scan.